**If we shut down our self-hosted Managed Agents server for maintenance while a risk detection check is running, does the check pick up where it left off?**

It doesn't. A check fails when the server shuts down while that check is running. Afterward, you can click **Run check** or wait for the next check.

A shutdown isn't the only explanation for a **Failed** label, so read the label's tooltip before you blame the maintenance window. When the tooltip says that the server's setup stopped the check, the reason is in the server log. On Docker Compose, read it with:

```bash
docker compose logs migrate cma-server
```